The chat assistant in a shoe store's app answers in long paragraphs, improvises on return questions, and forgets a customer's size between visits. Its developer wants a better foundation.

The Claude for commerce shopping agent, part of an open-source blueprint to fork and adapt, handles each of these complaints. It shows products, comparisons, plans, order status, and the cart as UI components rendered in the conversation, so a three-shoe comparison can appear as a component. It answers order, delivery, return, and policy questions from your own order and policy systems. It also remembers what a customer asks it to remember and applies that in later sessions, so "remember that I wear a size 9" can carry over to the next visit.

The order and policy answers come through the backend interface that the developer implements over the store's services. The code is at https://github.com/anthropics/commerce-agents.